**Network allowlist (Claude for M365)**

The network allowlist for Claude's Office add-ins is the set of specific domains that the add-in requires access to. The required domains are not the same for every organization. They differ depending on whether the organization uses the Anthropic API directly, a setup labeled 1P, or a third-party platform such as Amazon Bedrock, Google Cloud Vertex AI, or Microsoft Foundry, a setup labeled 3P.